**Latch MCP tools: how many, and what are they called?**

Nine. The Latch MCP, which connects Latch to Claude and is offered through the LatchBio plugin listing in the Claude marketplace, exposes these tools:

- `list_files`
- `get_file`
- `list_workflows`
- `get_workflow_schema`
- `launch_workflow`
- `list_executions`
- `get_execution`
- `get_task_logs`
- `list_workspaces`

Sorted by prefix, four names begin with `list_`, four begin with `get_`, and one, `launch_workflow`, begins with `launch_`. Sorted by subject, two names refer to files, three to workflows, two to executions, one to task logs and one to workspaces. LatchBio describes the Latch MCP's overall purpose as browsing data, starting bioinformatics workflows and monitoring workflow executions.